**I'm instrumenting an MCP server used through the Managed Agents MCP connector. Which value should I use as the parent so tool calls appear in one trace with Claude's spans?**

Take the W3C `traceparent` that the Claude API places in `params._meta` of MCP requests such as `tools/call`. A `traceparent` carries the trace context that links a child span to its parent. Start your server's spans from it, and they sit beneath the API's OpenTelemetry spans in the same trace.

In a `tools/call` request, the value references the MCP client span, so that span becomes the parent of your tool's work. The approach works with the Managed Agents MCP connector and with the Messages API's MCP connector. The API sends the value when your request has a `traceparent` header or a destination receives its spans.